The install succeeded, and the next task is an end-to-end check, which needs the domain of the tunnel that the Helm chart's setup component created (MCP tunnels are in research preview on Claude Platform). From a browser, go to `platform.claude.com/workspaces/default/resources/mcp-tunnels` in the Claude Console, pick the tunnel's workspace in the sidebar workspace picker, and open the tunnel's detail page. From a shell, decode the `tunnel-domain` key of the `mcp-tunnel` Secret: `kubectl -n mcp-tunnel get secret mcp-tunnel -o jsonpath='{.data.tunnel-domain}' | base64 -d`.